"Build AI agents and automations by chatting" is the tagline of a plugin in the Claude marketplace called CodeWords. Someone who wants to create agents or automations through conversation with Claude can find it at claude.com/marketplace/plugins/codewords. Adding it starts from that listing, where the link labeled "Add to Claude" opens in a new tab.